**Checking whether a Claude Tag domain entry is editable through the API**

Seeing **Read-only** beside a Bundle's domain entry in claude.ai doesn't answer whether the entry can be changed programmatically, because that label is about which methods the entry allows. Claude Tag read-only mode is a separate matter as well. To learn whether the beta Claude Tag API (for Claude Enterprise organizations only) treats an allow or block rule as locked against updates and deletes, check a field unrelated to either of those: the Boolean `read_only` in the entry's response.